**`Content-Type` and `anthropic-version` across platforms**

`Content-Type: application/json` and `anthropic-version: 2026-10-21` are the two headers common to every curl form of the beta Update a Telemetry Destination operation, which changes an OpenTelemetry destination. The requests for Claude Platform on AWS and for Google Cloud (Anthropic managed) send them with a JSON body, exactly as the direct Claude API request does:

```bash
-H 'Content-Type: application/json' \
-H 'anthropic-version: 2026-10-21'
```

The URL and the authentication vary by platform, while these two lines do not.